**Claude Code on Amazon Bedrock: no MCP skills in the `/` menu. Can I enable them myself?**

That is up to your administrator. When Claude Code runs on a cloud provider such as Amazon Bedrock, MCP skills (skills that an MCP server provides alongside its tools) are off until an administrator turns them on.

The administrator's decision also takes the place of the compliance-setting restrictions that apply to other sign-ins, such as the limits tied to HIPAA, zero data retention, or customer-managed encryption keys. Other requirements remain: Claude Code v2.1.331 or later, a Fable model or Claude Opus 4.8, Sonnet 5, Haiku 5.5, or later, and the endpoint requirement specific to cloud providers.